**My guess is that the beta Rust SDK for Claude only covers basic request and response calls, and I'd need to build streaming and retries myself. Right?**

No, both are included. Anthropic's Rust SDK for the Claude API, announced in public beta on December 16, 2026, supports streaming and retries. Alongside its typed requests and responses, the full list of supported features Anthropic named is streaming, structured outputs, retries, pagination, and tracing with OpenTelemetry. So a Rust developer who needs streamed responses from Claude, paged results, or OpenTelemetry traces can look to the SDK for that support.